**Why a regulated Claude organization may have no skills at first**

Members of a Claude organization with HIPAA readiness, or with another regulated configuration, may find that they can neither use Claude's packaged workflows nor share them with coworkers. That is the default state for these organizations, and an admin is able to change it. Two features start disabled and can be turned on by the admin: skills and skill sharing.